A piano teacher wants to let one student's parent text her assistant, but she isn't sure how to type the number: with dashes, with spaces, or with the country code.

The iMessage channel plugin for Claude Code identifies senders by handle address. That is either a phone number in `+country` format or the Apple ID email, and its form matches what appears at the top of the conversation in Messages.app. A phone number keeps the `+` and has no spaces or dashes:

```
/imessage:access allow +15551234567
/imessage:access allow friend@icloud.com
```

When the exact form is unclear, there are two places to check. One is the output of the plugin's `chat_messages` tool. The other applies only under the `pairing` policy, which answers unapproved senders with a code: the pending entry in the plugin's `access.json` file.